A marketing agency equipped its report-writing agent with skills, and they were simply present whenever the hosted container started. After bringing the sandbox in-house, a developer begins writing a script to copy them in by hand.

The script isn't needed. In Claude Managed Agents, an agent's skills are stored by Anthropic and copied into the sandbox for the session. A `cloud` environment downloads them automatically. In a `self_hosted` environment, the SDK helpers `EnvironmentWorker` or `AgentToolContext` do the fetching and place the skills in `{workdir}/skills/`, under the working directory.

That fetch needs two things: a `client` and a `session_id`. A developer using `AgentToolContext` should make sure both are supplied, and if `{workdir}/skills/` turns out empty, those two values are worth checking. `EnvironmentWorker`, the helper that polls for work and executes tools, is offered in the Python, TypeScript and Go SDKs.